A scheduling startup moved its calendar from `https://editor.example.com` to a new host. Daniel, who maintains the company's MCP App, updated the server's declaration and shipped it. The connector has a Verified listing in the Connectors Directory, yet the calendar no longer shows inside Claude.

The calendar is an embedded site, a website that the MCP App loads in an `<iframe>` inside its view. For a directory connector with a Verified listing, such a site loads only when the listing allows its origin, and the listing has to allow each origin. Adding the new host to `frameDomains` is only Daniel's half. A newly declared origin can't load until the listing allows it as well.

Until then, the view opens without the site and Claude shows no message, so Daniel should show a fallback in the view.